# Incident Review: The Batch Evaluation Passed and Live Traffic Failed

**What happened.** A team replayed saved multi-turn conversations through the Message Batches API on Claude Sonnet 5.6 to evaluate a release. Every item completed. After deployment, live Claude API requests that continued existing conversations returned 400 errors.

**The trigger.** The release changed "Find" to "Search" in one tool description. Claude Sonnet 5.6 runs a prefix check, which tests whether `system`, `tools`, and the earlier messages before a thinking block still match what Claude saw when it produced the block. A single word in a tool description is enough to fail it. Editing, inserting, reordering, or deleting an earlier message of any role also counts, as does altering text that precedes a thinking block inside its own message.

**Why live requests failed.** No request set `prefix_mismatch_behavior`, the beta setting that chooses what a failed check does. Left unset, the outcome follows the model that receives the request, and Claude Sonnet 5.6 answers with a 400 error. Claude Fable 5.2, Claude Mythos 5.2, Claude Mythos 5.1, and Claude Opus 5.6 do the same.

**Why the batch gave no warning.** Batches are an exception to those per-model results. An item with the setting unset gets no error, and the API can drop its failing thinking blocks. A clean batch run therefore said nothing about whether the history was intact.

**A second cause found during review.** Some conversations included a file sent by URL whose contents had been updated. For such a file, the check compares what the API fetched, so an unchanged URL didn't protect the thinking after it. On the Claude API, an MCP tool list is compared the same way, by fetched content.

**Action.** The team now builds `tools` once per conversation and resends that copy.